The 7am morning meeting calls for notes that are tight, opinionated and actionable, according to the Claude marketplace listing for the Earnings Reviewer plugin. One of the plugin's skills is designed for that format. It drafts a concise summary of what developed overnight, along with trade ideas and key events, for the stocks under coverage. Its name is morning-note.